Suppose an organization's Messages API traffic exceeds the input or output tokens per minute it has reserved on the Claude API. The extra requests proceed at the standard tier, the default best-effort service level, without the developer rerouting them. This automatic fallback is how Priority Tier treats requests beyond committed capacity. It concerns organizations that still hold a Priority Tier commitment, as new commitments are unavailable for purchase.